**Strict `anthropic-messages` model gateway here: no streaming, no web tools. Upgrading self-hosted Claude Managed Agents from 0.16.0. What changes, and what does it cost us?**

You need one change for each restriction, since either can make model calls from the new release fail after an upgrade from 0.16.0 or earlier. For streaming, set `inference.gateway.streaming` to `false`. For web tools, delete every `web_tools` setting.

The second change affects your agents in two ways. An agent that names a web tool and leaves that tool on is refused by your server. Other agents simply lose the web tools, and no error reports it, so review which agents relied on them. Unless a step says otherwise, upgrade settings like these go only in the new release's files.